Submitting a Claude message batch or checking on it produces a single object, while reading its results produces a sequence of items. The Anthropic C# SDK reflects that difference in how its methods are called. A single-object call looks like `batch = await client.Messages.Batches.Retrieve(batch.ID);`, and `Create` is awaited in the same way. The sequence needs a loop that receives each item in turn, which is `await foreach` over `ResultsStreaming`:

```csharp
await foreach (var item in client.Messages.Batches.ResultsStreaming(batch.ID))
{
    // runs once per result item
}
```